The Console provides two aids for Claude Managed Agents (beta). Quickstart templates are named starting points for building an agent. The session viewer shows a session's transcript, per-tool stats, cost and threads, and it needs no code. A link to the session viewer can target one specific event when this parameter is added:

```
?event={event_id}
```